**Verified status requests and appeals in the compliance feed**

Requesting Verified status or appealing a directory decision are examples of cases that an organization member can open in the Claude directory. The compliance activity feed, served by the Compliance API at `GET /v1/compliance/activities`, logs the opening of a case as `claude_directory_case_created`. A member's reply on one of the organization's open directory cases is logged under a separate type, `claude_directory_case_replied`.